**Q: What tells my server that a Zoom RTMS stream is over, and what cleanup should it do?**

A webhook does. According to the RTMS lifecycle guide in the partner-built Zoom plugin (anthropics/knowledge-work-plugins), the event is `meeting.rtms_stopped`, `webinar.rtms_stopped` or `session.rtms_stopped`. The handler responds with HTTP 200 first. It then uses `rtms_stream_id` to close the signaling and media connections and to delete both from the maps that track them.

```javascript
const RTMS_STOP_EVENTS = ['meeting.rtms_stopped', 'webinar.rtms_stopped', 'session.rtms_stopped'];

app.post('/webhook', (req, res) => {
  res.status(200).send();
  const { event, payload } = req.body;
  if (RTMS_STOP_EVENTS.includes(event)) {
    const streamId = payload.rtms_stream_id;
    signalingConnections.get(streamId)?.close();
    mediaConnections.get(streamId)?.close();
    signalingConnections.delete(streamId);
    mediaConnections.delete(streamId);
  }
});
```